A consulting firm's reporting tool must hand clients slide decks and spreadsheets. The developer has started writing long instructions that explain to the agent how to assemble those files.

Claude Managed Agents already offers pre-built Anthropic skills for this. A skill is a reusable, filesystem-based resource that gives an agent domain expertise, and the pre-built ones cover common document tasks: PowerPoint, Excel, Word, and PDF. They are referenced by name: `pptx`, `xlsx`, `docx`, and `pdf`.

With the TypeScript SDK, the name goes in `skill_id` with type `"anthropic"` (agent creation uses the `managed-agents-2026-04-01` beta):

```ts
const agent = await client.beta.agents.create({
  name: "Client Report Agent",
  model: "claude-opus-5-6",
  system: "You prepare client reports.",
  skills: [
    { type: "anthropic", skill_id: "pptx" },
    { type: "anthropic", skill_id: "xlsx" },
  ],
});
```

The agent uses these skills automatically when they are relevant to a task.